Three nested attributes, `always_allow`, `always_ask` and `auto`, make up the permission policy for tool execution on the `web_search` and `write` tools of a Managed Agents agent on Amazon Bedrock. None of them can be set through the `anthropic_beta_bedrock_agent` data source in the Anthropic Terraform provider, since they are read-only there. The block that holds them for either tool config is named `permission_policy`.

```text
tools.agent_toolset_20260401.configs.write.permission_policy
tools.agent_toolset_20260401.configs.web_search.permission_policy
```